Dashboard data about Zoom meetings starts with `GET /metrics/meetings` for the list, `/metrics/meetings/{meetingId}` for one meeting's details, and `/metrics/meetings/{meetingId}/participants` for its participants. Appending to the participants path narrows the request: `/qos` lists quality of service (QoS) for participants, `/{participantId}/qos` returns it for one participant, `/sharing` gives sharing/recording details, and `/satisfaction` returns post-meeting feedback through `participantFeedback`. The Zoom plugin for Claude files these `GET` operations under the Dashboards tag of the Zoom Accounts API.